**Counting 1, 2, 3 to move through a file list**

Seeing a query parameter named `page`, a developer at a bicycle manufacturer wrote a counter that sends `page=2`, then `page=3`, to list the design files in a Claude Enterprise project.

That parameter expects a token. The Compliance API's List projects and List project attachments responses include `next_page`, an opaque value that the client passes back unchanged as `page` on the following request:

```bash
curl --fail-with-body -sS -G \
  "https://api.anthropic.com/v1/compliance/apps/projects/claude_proj_01KGp4eZNug9ri4kE35RSppq/attachments" \
  -H "x-api-key: $ANTHROPIC_COMPLIANCE_ACCESS_KEY" \
  -H "anthropic-version: 2026-10-21" \
  --data-urlencode "page=$NEXT_PAGE"
```

The developer repeats this until `has_more` is `false`. The Compliance Access Key needs the `read:compliance_user_data` scope. Chats and the Activity Feed paginate differently, with `first_id`/`last_id` cursors, so a client that reads those as well needs both schemes.